Impersonating the stack's own proxy, `mcp-proxy`, in a Claude Enterprise MCP tunnel becomes possible for a party that has the setup token and the connect token together. A forward proxy can read both of them, along with the tunnel hostnames, when it inspects all of the stack's connections. The precaution for this full inspection case is to revoke the setup token after setup.